**Here's our chain: we serve Claude to software vendors, and those vendors serve Claude to their own clients. I figured our Enterprise Frontier Safeguards approval flows down to those clients. Does it?**

It doesn't reach that far. When your customers serve Claude to customers of their own, those downstream customers can't get Enterprise Frontier Safeguards (EFS) through you. In your chain, that means the vendors' clients aren't covered by way of your platform.

EFS, in beta for customer traffic, lets your eligible customers use supported Claude models with their safety data in a bucket that you or they hold. A company that wants to offer EFS needs Anthropic's approval, and it can ask its Anthropic account team or the Anthropic sales team.